Automatic resumption of paused turns in Python

When a server-side tool reaches its iteration limit, the Claude API ends the turn with the stop reason `pause_turn`, and the conversation has to be resumed for work to continue. Whether the Python SDK's beta tool runner does that unaided depends on the installed package version. Older releases leave the pause unresumed. A developer who wants `client.beta.messages.tool_runner(...)` to handle it needs `anthropic` 1.1.0 or newer.